Before shipping a Windows app for virtual book clubs, Hana notices that nobody in her test sessions was ever asked whether they agreed to be recorded. She wonders where that question went.

Her code came from the Zoom plugin's cloud recording example for the Zoom Video SDK for Windows, in Anthropic's knowledge-work-plugins repository. In that SDK, the recording status notification comes with an `IZoomVideoSDKRecordingConsentHandler*`. When the pointer is non-null, the example accepts recording consent automatically:

```cpp
if (handler) {
    // Automatically accept recording consent
    // In production, you may want to prompt the user
    handler->accept();
    std::cout << "Recording consent accepted" << std::endl;
}
```

No prompt appeared because `handler->accept()` answered on each user's behalf. As the comment says, in production you may want to prompt the user instead. Hana could show a question and call `handler->accept()` or `handler->decline()` according to the answer, knowing that declining leaves the session.